A `curl` call from the `bash` tool in Claude Managed Agents (beta) can send a placeholder and still arrive at the service carrying the real key. The swap happens at egress, once the request is on its way out of the sandbox, and only when the destination is among the credential's allowed hosts. Inside the sandbox, the opaque placeholder is all that code can see. This is how a vault credential of type `environment_variable` behaves.